The operator of a price-comparison site sees an agent's script collect supplier quotes, hit an error partway through, try another call, and then get ended by the server. The session had just used up its spending allowance.

This is how Claude Managed Agents (beta, header `managed-agents-2026-04-01`) treats a session with async tools at the cap of its session budget. New calls don't run from that point. The first call that a script makes at the cap returns an error to the script. If the script makes another call after that error, the server ends the script once its open calls have results.

The ending is therefore not always immediate. If three supplier lookups were open when the script made that further call, the server waits for their results and then ends the script.